**Print the CA fingerprint: where to run it for each install**

"Print the CA fingerprint" is the step that shows which certificate authority (CA) an install of a Claude Enterprise MCP tunnel uses. On Helm, use each install's own name and cluster context. On Docker Compose, work from each install's own deployment directory. A host that was added to a Docker Compose install uses the CA of its first host. When the results are compared with **Certificates** on the tunnel's page, don't expect a forward proxy's CA among them.